An engineer testing a Schwab connection copies the shortened account number from one answer into the next request, and wonders why that isn't the right input.

Schwab's tools return each account in two forms: a masked number, such as `****1234`, and an `accountKey`. Every tool that takes an account takes the key. The masked number is not a valid input.

The Schwab read rules in Anthropic's Claude for Financial Advisors plugin therefore tell Claude to pass the account keys it was handed. Two limits come with that. A key is good for the current conversation only, so the engineer cannot count on one from an earlier conversation. And Claude must never return a key in a field, so keys go into tool calls and stay out of the results.